**Trustfull and its connector for Claude**

Trustfull is a fraud intelligence platform. Organizations use it to detect fraud and to investigate it, and it works from signals tied to three kinds of identifier: phone numbers, email addresses and IP addresses.

Trustfull's listing on the Claude marketplace names five areas in which fraud teams apply this intelligence. They are account creation, account takeover, payments, merchant risk and ongoing investigations.

The Trustfull connector makes the platform's fraud intelligence and risk assessments available inside Claude. It supports three kinds of work:

1. **Retrieval.** A user can pull risk signals and reason codes from Trustfull.
2. **Joint investigation.** Multiple identifiers can be investigated together, so a case that involves a phone number and an email address does not have to be split into separate inquiries.
3. **Explanation.** A user can ask Claude to analyze the findings and explain them.

The platform and the connector play different parts. Trustfull supplies the intelligence, drawn from phone, email and IP signals. The connector carries that intelligence into Claude, where a user can have it analyzed and explained.